**Enabling auto-approval while creating an OpenShell sandbox**

A reviewer who wants a new NVIDIA OpenShell sandbox to start with auto-approval of policy proposals does not need a separate `openshell settings set <name> proposal_approval_mode auto` step afterwards. The same sandbox-scoped `proposal_approval_mode` setting can be written at create time, though a gateway-scope value overrides it when both exist. OpenShell's policy advisor guide (v0.1.2) gives the CLI shorthand for this as the `--approval-mode` flag:

```
openshell sandbox create --approval-mode auto
```